The additional utilities in the Model Context Protocol (MCP) specification, version 2026-07-28, number seven: progress tracking, cancellation, subscriptions, completion, pagination, caching and error reporting. They are listed apart from the base protocol, from the server features (Resources, Prompts and Tools), and from Elicitation, the feature that clients may offer to servers.